**`forceRemoteSettingsRefresh`**

`forceRemoteSettingsRefresh` is a Claude Code setting that changes what happens to server-managed settings, the centrally delivered configuration for Teams and Enterprise organizations, when the API is unavailable.

```json
{
  "forceRemoteSettingsRefresh": true
}
```

With the value `true`, the CLI exits at startup even if a cached copy of the settings exists. A sign-in through a Claude apps gateway behaves the same way. In both cases, `claude auth` subcommands are exempt from the exit.